# Design note: when imported data takes effect in Claude Desktop on 3P

Claude Desktop on third-party (3P) activates imported data on different schedules. The cases below assume that `enabled` is on under `claudeAiImport`. For an export file from another device, they also assume that the user has confirmed the file is their own.

**Active with no further step**

* *Memory from another device.* Claude uses it right away, and that includes runs of scheduled tasks. Paused memory is the exception: the file contains it, and the import leaves it out.
* *App preferences.* Any that the user hasn't set on the new device apply at once.
* *Memory from claude.ai.* In Claude Desktop 20.10192.0 or later, a claude.ai data export can carry the memory that Claude has of the user on claude.ai. A checkbox in the import wizard controls it, and the box begins selected if the user signed in to claude.ai to get the export. Claude uses it right away, in scheduled task runs too. An administrator keeps it out by turning off memory for everyone.

**Active after a user action**

* *Project instructions* wait for the user to accept them. The project's files don't wait, and the import copies them into a new folder for each project.
* *Local MCP servers* appear in a second dialog, which shows up to five for each import with full commands and environment variables. Adding a server is the trigger, and Claude Desktop tries to start it immediately.

**Never carried over**

* *Tool permissions.* They aren't imported, so a block that the user placed on a local MCP server's tool on the old device has no effect on the new one.